**If I delete a project through the Compliance API, that just gets rid of the project entry, right? I assumed the uploaded files would stay around somewhere.**

No, the files go too. `DELETE /v1/compliance/apps/projects/{project_id}`, the Delete project endpoint in Anthropic's Compliance API, hard-deletes the Claude project together with all of its associated data. That includes:

- every document and file in the project
- every role assignment
- the knowledge base, if RAG is enabled for the project
- sync sources

Chats are handled differently. The project must have none attached when you make the call, and the endpoint answers with a 409 if any exist.